**Q: My Claude Code footer says `← 2 agents`. What's that?**

Two background sessions are waiting on your input. In a regular `claude` session, that footer spot relates to agent view, the research preview screen for background sessions, which you open by pressing `←` on an empty prompt.

For the first ten seconds after a session opens, the footer shows the hint `← for agents`. While background sessions wait on you, the same spot counts them, as in `← 2 agents`, and it reads `← 99+ agents` once more than 99 are waiting. The count refreshes about every ten seconds while the terminal is focused, and immediately when focus returns to it. Screen reader mode hides the hint and its counts.